**Error or full price: choosing how a fallback credit retry fails**

Some Claude API applications would rather get an error than pay the normal price when a fallback credit token (beta) doesn't redeem on the retry of a refused request. For them, a failed token check can come back as a 400 error with nothing billed, and unavailable redemption as a 529 error. That behavior is `strict` mode. Other applications prefer an answer even without the credit, so in both situations the retry is served and charged at the normal price. That behavior is `best_effort` mode.